**Q: When Claude in Slack needs my OK for a connector action, what happens, and can everyone in the thread see the request?**

A: Claude asks you privately. The Claude Code 2.1.300 changelog added to Claude Tag a card that appears in Slack threads for connector actions needing your approval. It offers two choices, Allow once and Deny, so Claude asks instead of refusing the action. The card is private to you. Other people in the thread see only that Claude is waiting on you, not the card itself.